**Prompt review: a history student's request**

A student preparing a history essay drafted this message for an AI assistant:

```
Summarize chapters 4-6 and write three arguments for my essay.
```

The comments below review it against the Claude Academy course AI Fluency for Students.

**Comment 1: no learning goal.** The message names outputs but not what the student wants to learn. Delegation, one of the course's 4Ds alongside Description, Discernment and Diligence, means two things for a learner: maintaining problem awareness about what one is trying to learn, and choosing AI systems designed for education. The student should settle both points before sending anything.

**Comment 2: the summary replaces the reading work.** The course's example study protocol for reading comprehension, an instruction the student gives the AI for that need, puts the explaining on the student: "Ask me to explain key concepts in my own words."

**Comment 3: the arguments would belong to the AI.** For writing, the course's example is "Help me develop my own arguments through questioning."

**Comment 4: the purpose is unstated.** When configuring Claude or another assistant as a learning partner, the course has students specify that they want help learning, not completing assignments.

**Revised message:**

```
I am trying to learn the material in chapters 4-6.
I want help learning, not completing the assignment.
Ask me to explain key concepts in my own words.
Help me develop my own arguments through questioning.
```

The revision asks more of the student, which the course expects. It holds that genuine learning with AI demands more effort than shortcuts, and that this effort builds the real understanding, capability and confidence that serve a student in exams, interviews and a career.